Project instructions in Claude work best when they are concise and focused on essential information. They should carry general context about the project, key guidelines, and Claude's role. Instructions for a specific task belong in the chat itself. Shortening project instructions is one way to maximize the space available in the context window, the fixed amount of information Claude can work with in a single chat, and to optimize usage limits.